Aisha has two secrets on her laptop. Claude Code's sandboxed commands should never touch her database password file. Her API token is different, because commands must still send it in outbound requests, though she doesn't want them to read its value.

Each entry in Claude Code's `sandbox.credentials` setting has a `mode`, and the two modes match her two needs. `deny` hides a file's contents, or removes a variable from the environment that Claude Code starts sandboxed commands with. `mask` replaces the value with a placeholder, and the sandbox proxy substitutes the real value on outbound requests.

She gives the password file `deny` and the token variable `mask`. Claude Code honors `mask` entries only from user settings, managed settings, and the `--settings` flag, so hers goes in `~/.claude/settings.json`. The file's `deny` protection lapses if she disables filesystem isolation.